**Briefing: what Zoom MCP access requires in the Zoom plugin for Claude**

The `zoom-mcp` skill, part of the partner-built Zoom plugin in anthropics/knowledge-work-plugins, describes three layers of requirements for Zoom MCP tools: the app type, the OAuth scopes and the account features.

*App type.* Tool use in this plugin runs through a General app with user-level OAuth. Server-to-Server OAuth should not be relied on as a supported MCP auth model here, the skill warns.

*Scopes.* Scopes are the named permissions attached to an OAuth token. Zoom MCP uses its own granular set, which is not the same as the older broad REST scopes. The skill names seven key scopes for the main server:

- `ai_companion:read:search`: search across Zoom Meeting, Zoom Chat and Zoom Doc, returning the most relevant results for the query
- `meeting:read:search`: search and view meetings
- `meeting:read:assets`: view a meeting's assets
- `cloud_recording:read:list_user_recordings`: list all cloud recordings for a user
- `cloud_recording:read:content`: read recording content
- `docs:write:import`: create a new file by import
- `docs:read:export`: read file content in Markdown format

*Account features.* Semantic meeting search, meeting assets and recording-content retrieval need AI Companion features on the account, such as Smart Recording and Meeting Summary, to return useful results. The skill calls these feature prerequisites and says they are not scope substitutes: switching them on leaves the OAuth scope requirements in place.